Consider a Claude request that resends 10 images from previous turns, contains 9 computer use screenshots inside `tool_result` content, and attaches 2 PDFs. Its image total is 19, since resent and nested `image` blocks are all counted. On Claude Models on Google Cloud (Google managed) and on Amazon Bedrock, the two document blocks are counted too, giving 21. On those platforms the request has passed the 20-image threshold, and the stricter per-image dimension limit for many-image requests governs every image in it.